Transcripts from a Claude-powered documentation-writing agent show it dutifully creating an outline file because the opening prompt demands one. The maintainer reasons that ignored instructions are free, but this one is obeyed, so removing it must lower the cost per run.

Obedience does not establish cost. One measured case counted how often each piece of prompt scaffolding was actually followed. A forced-reasoning ritual was fully ignored, while a plan-file instruction was obeyed in 17 of 20 runs. Deleting all of it saved nothing, because per-run cost was bound by turn count and context growth, not by the opener's text.

In an eval-driven cost-reduction search, the maintainer should run the cleaned prompt on the frozen model and look at telemetry such as tool rounds and output tokens per case alongside the bill. An edit is adopted only when it is cheaper beyond a registered margin, holds quality, and shows its predicted mechanism.